**Thinking from one conversation replayed in another**

When a harness keys its sessions incorrectly, a thinking block from one conversation can end up in a request for a different one. Claude models with preserved thinking, including Claude Mythos 5.2 and Claude Haiku 5.5, have replayed thinking verified against its original conversation, so the foreign block fails. Looking for an edit to earlier turns is the wrong diagnosis here; repair the key that keeps conversations apart. The Claude API identifies this case as `kind=unrelated` / `pattern=foreign_prefix`.